**Q: Outline of AI Fluency for Scientists?**

The beta Claude Academy course AI Fluency for Scientists has six sections, in this order:

1. "Lay the groundwork" covers planning how you will collaborate with AI and what data you will share.
2. "Give AI the context and goals it needs" makes context persist between sessions.
3. "Build good habits for working with AI" gives you seven habits.
4. "Learn to work agentically" teaches handing over a whole workflow.
5. "Find the edge of Claude's evolving capabilities" shows first-hand how far AI can go today.
6. "Set benchmarks for the progress that matters to you" has you build your own benchmark.

Together they hold 40 lessons and take about 3 hours.